**How to set up Claude before requesting an investment model**

Claude Academy's "Build financial models" use case has Claude research a deal and produce an Excel workbook. The setup takes four steps.

1. **Open the connector library.** Connectors give Claude access to financial data providers, so its research and analysis draw on current data instead of figures that you collect by hand from several places. Browse the connector library in Claude's settings to find tools from trusted financial partners.

2. **Enable the three required connections.** This use case lists S&P Global, Daloopa and Box as required context. With all three enabled, Claude can access your financial research stack.

3. **Decide on Web Search.** This step is optional. When Web Search is on, Claude can bring in current market context and historical scenario precedents. It is useful when you want to know whether a company's customer concentration is typical for its sector, or when you want recent sector growth trends to stress-test a growth assumption.

4. **Write a specific brief.** Describe the investment opportunity and what your partners need to see. State the deal parameters, the key questions and the timeline. Parameters include the stake size, the entry and exit multiples, annual recurring revenue (ARR), growth and margin. The example deal, a healthcare SaaS company called MediTech Solutions, states them in two sentences:

```text
Deal structure: $75M growth equity stake at 3.6x ARR entry, exit at 7.0x
in year 5. Current metrics are $50M ARR growing 35% with 18% EBITDA margin.
```

A key question should be equally concrete, such as "How do returns look if growth slows to 25% or 20%?"